**Background session settings and the working directory**

A Claude Code background session, which is a conversation that runs without an attached terminal and is listed in agent view (research preview), reads its settings from the directory it runs in. The result is the same as if you had started `claude` in that directory with the configuration flags the session carried over. The `env` values in project settings are included. An `ANTHROPIC_MODEL` value or a provider variable set there applies to every background session in that directory.